**What does a realistic multi-resource `ant apply` repo look like, and how do I confirm everything got applied?**

A code-review project with two agents, a skill, an environment, a memory store and a deployment has six files:

- `agents/reviewer.md`
- `agents/lead.md`
- `skills/pr-summary/SKILL.md`
- `environments/cloud.yaml`
- `memory_stores/review-notes.yaml`
- `deployments/nightly.md`

From the repository root, apply the whole directory at once:

```bash
ant apply .
```

To confirm, open `claude-lock.json`, the lockfile that records the ID of each Claude API resource created. It then has an entry for every file in the project. `ant apply` requires CLI version 1.30.0 or later; if `lead.md` lists `./reviewer.md` by path under `multiagent.subagents.predefined_agents`, you need 1.40.0 or later.